Amara is a consultant with three customers. She has started adding each customer's background to the one brief that Claude Cowork reads in every session, and the brief now mixes her writing preferences with details that matter to only one engagement.

Cowork separates these two kinds of context. Global instructions cover the user: Amara's role, her shorthand and how she likes output delivered. Projects cover what the user is working on. A project is a workspace tied to a specific stream of work, such as a customer, a recurring deliverable or a launch. Amara should keep her personal preferences in global instructions and create one project per customer by clicking **Projects** in the sidebar and then **New project**. Each customer's background goes into that project's own instructions, which are scoped to that project.